Two edits are waiting in a data analyst's pull request. One tightens the wording of a conventions file for Claude, and the other renames the whole bundle of instructions. He wants to know whether Terraform will treat them alike.

It will not. In the Anthropic Terraform provider (public beta), the `anthropic_skill` resource manages a Claude skill, a directory of files with a `SKILL.md` at its root. Changing a file, such as `sql-style/conventions.md`, publishes a new version of the same skill. Changing the `name` in `SKILL.md`, together with its directory, replaces the skill instead.

The difference matters because replacing a skill deletes every published version. With `deletion_protection` at its default of `true`, Terraform refuses the replacement until he sets that argument to `false` and applies that change first. The wording fix alone only adds a version.